Working from a hotel during a conference, Daniel runs the same admin script that succeeded at the office yesterday. Today the Claude API answers `403` when the script reads the organization's permitted network ranges, and the response body holds `ip_not_in_allowed_range` in `error.details.error_code`.

The allowlist is blocking him. While an organization's IP allowlist is enforced and holds at least one range, a request to `GET /v1/organizations/ip_allowlist` from an address outside the list returns `403`. The code `ip_not_in_allowed_range` means that the allowlist is enforced and the request came from an address outside it or from an unknown address. Daniel needs to send the call from an address within one of the listed ranges. The IP Allowlist API is in beta for Claude Enterprise and Claude Console organizations and requires the header `anthropic-beta: admin-ip-allowlist-2026-10-22`.